`claude-opus-5-6`, the model ID for Claude Opus 5.6, needs a generous `max_tokens` on on-demand compaction requests, because its summaries run long. On-demand compaction is the Claude API beta (header `compact-2026-09-04`) that returns a conversation summary instead of a reply. The minimum to set on this model is 16,000. With the effort level at `xhigh` or `max`, the minimum rises to 64,000 and the response should be streamed. A call that reaches its limit returns no summary.